Projection Assumptions is a part of the equity research report that Task 5 of Anthropic's initiating-coverage skill marks as critical new writing. It totals 2,000-3,000 words of specific, quantified assumptions. Claude is told to read the financial model's Scenarios tab to inform the assumptions and its Revenue Model tab for product and geography projections. The text gives 8-12 points per major product and 6-8 points per major region, and it also covers margin, opex (operating expenses), capex (capital expenditure) and working capital assumptions.